Nothing in the request changed except the model name, yet the screenplay-feedback tool's cost and behavior shifted after its move from Claude Opus 5 to Claude Opus 5.5. The developer had never set how hard the model should work and assumed that setting carried over.

It didn't. The effort parameter, which governs thinking, tool calling and self-verification, has a default on the Claude Messages API that differs by model:

| Model | Default effort |
| --- | --- |
| Claude Opus 5 | `high` |
| Claude Opus 5.5 | `medium` |
| Claude Sonnet 5.5 | `high` |
| Claude Fable 5.2 | `high` |

Her tool went from `high` to `medium` without her choosing it. Pinning the old level doesn't guarantee the old behavior either, since how much a model thinks at each level can differ between models. She should sweep effort again on Claude Opus 5.5, running two or three levels on real scripts in separate sessions.